**Developing several features at once instead of one after another**

A developer with three unrelated tasks does not have to finish them in sequence. All three can move forward simultaneously when each is handed to its own copy of the coding tool, much as a lead would split work among engineers. In Claude Code this is done by running multiple instances in parallel, which is practical because Claude is lightweight enough to spin up repeatedly. Give every instance an isolated copy of the project, since copies editing the same files may produce conflicting code.